**Do I have to give Anthropic my customers' names or emails to create a user profile?**

I'm new to Claude Platform and we hardly collect anything at signup, so I'm not sure what I'd even send.

**Answer:** No identifying information about the end customer is required. A user profile, the record that lets Anthropic separate one customer's Claude requests from other traffic under your organization, is created by calling `POST /v1/user_profiles`. Every field in that request is optional, so the smallest valid body is an empty JSON object:

```json
{}
```

The response returns the new user profile, including its ID, which begins with `uprof_`. You send that ID on each request you make for the customer. Details such as a name or metadata can be added if you want, and how much you share is your decision.